A bridge-inspection app reported a load analysis as started, received an empty reply from Claude and discarded it. The analysis has now finished, but the history still ends with the app's own "started" message.

Async tools on the Messages API send a `status: "running"` result first and a final `tool_result` later. When the response in between was left out of `messages`, Anthropic's Python loop pops the last `user` message and rebuilds it, merging old and new results by `tool_use_id`. `last_results` holds the last message's results and is cleared whenever a response is stored:

```python
def add_results(results):
    if last_results:
        messages.pop()
    for result in results:
        last_results[result["tool_use_id"]] = result
    messages.append({"role": "user", "content": list(last_results.values())})
```

The finished analysis replaces its running result, and results of other calls stay in the message. Replacement is correct when a final result follows a first running result. A loop that sends progress updates needs different rules.